**I'm new to agentic coding and curious what an agent does from start to finish in a real company setup. What are the steps in Garner Health's Claude Code lifecycle, and when does a person get involved?**

In Garner Health's standardized software development lifecycle, as Anthropic described it in August 2026, a Claude Code agent works through this sequence:

1. It picks up a task.
2. It explores the context it has access to.
3. It commits context files to the repository.
4. It runs "antagonistic research," a stage in which it pressure-tests its own assumptions.
5. It moves on to implementation.

The agent pauses for a human only when it needs context that it can't find on its own. Garner runs this lifecycle as a plugin of standardized skills.